**Briefing: evidence for a whistleblower investigation in the employment-legal plugin**

*Scope.* This briefing covers the whistleblower sources checklist in the internal-investigation skill, part of the employment-legal plugin in Anthropic's claude-for-legal GitHub repository. The skill's intake describes the whistleblower type as retaliation for protected activity. The checklist is a template of evidence to gather, which the attorney reviews for fit.

*The report itself.* The template begins with the complainant interview and the original complaint or tip, in written form if one exists. It separately lists records on the underlying allegation, meaning "the thing complainant blew the whistle on."

*What happened afterward.* Another item collects records of any adverse action taken against the complainant after the protected activity. Interviews with the people who made that decision appear as item 5, and item 9 lists respondent/decision-maker interviews. The email/messaging review is aimed at decision-makers during the relevant timeframe.

*Two analytical items.* One compares the complainant's treatment with that of other employees, and the other measures the gap in time:

```yaml
  - id: 6
    source: "Comparator data — treatment of similarly situated employees
             who did not engage in protected activity"
    status: open
    notes: ""
```

```yaml
  - id: 8
    source: "Timing analysis — proximity of protected activity to adverse
             action"
    status: open
    notes: ""
```

*The last item.* Item 10 is Upjohn warning documentation. Every one of the skill's four checklist templates (HR, financial misconduct, executive misconduct and whistleblower) ends on this item. Only the HR template spells out the task, which is to confirm that Upjohn warnings came before the interviews and were documented.